**An old lab server that can't take the newer SDK**

A university lab has a shared machine that still runs Python 3.7. Samuel, who administers it, is asked by a doctoral student to update the Anthropic Python SDK so that her annotation scripts can use newer features.

The interpreter is the obstacle. Version 0.39.0 of the Anthropic Python SDK, released on 2024-11-04, dropped support for Python 3.7. The release before it was 0.38.0 (2024-11-01).

Samuel has two options. He can leave the machine on Python 3.7 and keep the SDK below 0.39.0, in which case the student goes without anything added from that release onward, such as citations in 0.45.0 (2025-01-23). Or he can give her a newer Python version and then update the SDK in that environment.